An `mcp_oauth` vault credential is refreshed at a token endpoint, and a self-hosted Claude Managed Agents server contacts that endpoint only when its host has been allowed. The same condition covers workload authorization grants: an OAuth authorization server that you listed can name a token endpoint, but being named is not enough for the server to connect there. The endpoint's host has to be present in one setting, `mcp.allowed_hostnames`.